**Q: I only approved my email app, but Claude clicked a link and Chrome opened. I never gave it Chrome. Is the permission system broken?**

This is a known limit of computer use, the Claude Desktop beta (Pro, Max, and Ultra plans) that lets Claude operate your apps in Claude Cowork and Claude Code. Claude asks permission per app, but actions it takes in one app can affect other apps. Clicking a link in your email app might open that link in Chrome even though you never explicitly granted Claude permission to use Chrome. Anthropic's safeguards can prevent Claude from seeing the Chrome window, but they can't stop the link from opening. When you approve an app, consider what its actions could trigger elsewhere on your computer.